`/legal-builder-hub:skills-qa` evaluates a skill against the Legal Skill Design Framework. The command belongs to the legal-builder-hub plugin in Anthropic's anthropics/claude-for-legal repository. As the plugin's cold-start interview describes it, a run of the framework covers nine design parameters, three failure modes and a trust-surface check.

```
/legal-builder-hub:skills-qa
```